A Python loop over Claude Platform workspaces can print more than 10 rows even though the call passed `limit=10`. That result is expected: the number is a page size, and iterating makes the Anthropic Python SDK keep fetching additional pages automatically. The behavior belongs to the Admin API listing method, `client.organization.workspaces.list`, shown here with an Admin API key set in `ANTHROPIC_API_KEY`:

```python
client = anthropic.Anthropic()
for ws in client.organization.workspaces.list(limit=10, include_archived=False):
    print(ws.id, ws.name)
```